**SSE `ping` events and unbuffered streaming for Claude Desktop on 3P**

SSE `ping` events are part of the provider's response stream, and an LLM gateway for Claude Desktop on 3P (third-party) must stream them through without buffering, together with the rest of the response. The requirement affects compaction of long conversations and Auto mode verdicts. Compaction uses a summary request that carries the whole conversation. While the provider works on that request, the pings can be the only bytes on the connection.